A call to `GET /v1/models` returns the answer to a common question after a Claude API 404: which models can this organization use? Once that is known, the `model` field should hold an exact model ID from the models documentation. Aliases are accepted as well, `claude-opus-5-6` being one example. These steps address a `not_found_error` that was caused by the model ID.

```
GET /v1/models
```